**Lab notebook: testing prompt caching on two Claude API endpoints**

*Goal.* Find out whether prompt caching shortens time to first token (TTFT), the wait before a reply starts, for a product-tagging endpoint with a short prompt and a manual-lookup endpoint with a long one.

*Setup.* The manual-lookup prompt opened with the user's question and put the equipment manual after it. I swapped them: the unchanging manual goes first, the varying question last. That alters what the model reads, so I re-ran the eval (our quality test set) before timing anything, and quality held. Then I placed `cache_control` markers on both endpoints.

*Expectation.* A call that reads the cache does not reprocess the cached prefix, so its TTFT should fall, and by more as more of the prompt is cached.

*Manual lookup.* TTFT dropped clearly on calls that read the cache. Caching is a latency lever here.

*Product tagging.* I could not measure any change in seconds. This outcome is possible on short prompts, where the time saved may be too small to detect even when the cost saving is large. For this workload caching is not a latency lever, so whether it stays will be settled on cost.

*Open question.* The first manual lookup after a quiet spell is still slow, and a technician is waiting on it. Three options cover that gap: pre-warming the cache, a longer cache duration (TTL), or keep-alives. Each is billed, so the write-up will list cost beside seconds saved. Tagging runs unattended and nobody sees its first wait, so pre-warming is off the table there.